**Three conditions that admit fast mode to a sweep**

Fast mode joins a Claude model x effort x thinking latency sweep as a fourth axis under any of three conditions. The cost limit per task admits it. The user asked what it buys. Or it is paired with savings, a smaller model for instance, that could keep total cost per task within the limit. Where no such pairing is promising, it goes unmeasured, and the options table lists it as "not tried: above your cost limit" with its price from the Fast Mode documentation.